An architecture firm subscribes to Sofia's design review tool, which runs on Claude. Twenty architects there share the subscription, and all their requests go out under the firm's single customer identifier. Sofia would like to distinguish one architect from another and is tempted to register each as a separate customer.

The firm's identifier is a user profile, the opaque ID a platform assigns to an end customer and sends with every request for that customer. Because her customer is a company, one profile for the company is correct. To tell people within that company apart, she can also send an opaque identifier in `metadata.user_id`. Each request then carries two values: the firm's profile ID from Anthropic, and in `metadata.user_id` an opaque value standing for the architect, in place of something like a name.